**`confirm` gets the tool and its input, never the screen**

`confirm` is the gate for actions with real effects in the beta computer toolset of the Claude Python and TypeScript SDKs. For each call it receives the tool and that tool's input; the screen isn't part of what it is given. A purchase or a sent message therefore shows up as a plain `left_click`, `type` or `key`, like any other. Decide which tools require approval by looking at which applications Claude is able to reach on that desktop.